A timeout or a network failure leaves a Claude API call with no response, which makes it a separate case from error responses such as a 429. Python code using the latest Anthropic SDK handles that case with `anthropic.APIConnectionError`, in a branch of its own. A connection lost after a stream has started is an exception: that error might not land in this branch.

```python
client = anthropic.Anthropic()

try:
    client.messages.create(
        model="claude-opus-5-6",
        max_tokens=1024,
        messages=[{"role": "user", "content": "Define entropy."}],
    )
except anthropic.APIConnectionError:
    print("Network failure or timeout")
except anthropic.APIStatusError as e:
    print("Error response:", e.status_code)
```